**Q: We already pulled data for a wallet in Tres Finance last week. A colleague says I can collect it again without ending up with duplicate transactions. Is she right?**

She is. Re-running a commit, the Tres Finance job that pulls on-chain data for onboarded wallets, on the same wallet is safe. The tres-data-collection-commit skill in the TRES Finance plugin for Claude Code states this under the heading of idempotency and gives the reason: Tres deduplicates transactions by on-chain identifier. A transaction collected in an earlier run is matched by that identifier when the `triggerCommit` mutation runs again for the wallet, so it is not duplicated.